Every exchange for a Claude API access token needs a JWT that has not been exchanged before, which is the default for tokens carrying a `jti` claim. Who supplies it? When your own code calls the identity provider, request a new JWT each time and skip the cache. When the Anthropic SDK reads `ANTHROPIC_IDENTITY_TOKEN_FILE`, replace the file's token well inside the Anthropic token's lifetime, ahead of the next refresh. Either practice avoids the Workload Identity Federation failure `jti_reused`.